**What does the Claude API actually count when it rate-limits me?**

*Just requests per minute, right?*

Request count is only one of the measures. Claude API rate limits are currently measured in three key metrics:

1. Requests per minute (RPM)
2. Input tokens per minute (ITPM)
3. Output tokens per minute (OTPM)

Input tokens and output tokens each have their own per-minute metric, separate from the request count. Exceeding any one of the three returns a 429 error, so staying under your RPM limit doesn't protect you if you go over ITPM or OTPM. The value of each limit depends on your organization's usage tier.